A user might click "Reject", press Escape to close a dialog, or be working in a client that fails to process what the server asked for. A Model Context Protocol (MCP) server MUST cope with each of these outcomes: the explicit decline (`action: "decline"`), the cancellation (`action: "cancel"`), and the client-side failure. It also SHOULD NOT count on success every time it asks. These are the error handling rules for elicitation, the MCP 2026-07-28 feature through which servers ask users for additional information via the client.